Ticket-stub scanning for a minor-league ballpark runs in Kubernetes, while its post-game recap writer runs on a plain Unix host. Both will call the Claude API, and the developer needs the exact Idira name of each to grant access.

That name is the SPIFFE ID, which a Claude Workload Identity Federation rule matches. It comes from filling in the template of the node group in Idira Secure Workload Access (SWA). The defaults differ by environment:

```text
Kubernetes: spiffe://<trust-domain>/<node-group>/ns/<namespace>/sa/<service-account>
Unix hosts: spiffe://<trust-domain>/<node-group>/workload/<identifier>
```

A filled-in Kubernetes ID looks like `spiffe://prod.example.com/k8s-nodegroup/ns/my-namespace/sa/my-service-account`.

These shapes hold only for the default templates. A node group with a custom template, or an ID that includes a pod or container name, counts as a special case, and the developer should review those special cases before following the standard setup.